Deal Desk is a workshop sample for Claude Managed Agents, kept in the `production-ready-agent/` folder of the GitHub repository `anthropics/cwc-workshops`. That repository collects materials from Code with Claude workshops run by Anthropic. The app is a chat-first UI placed over a multi-agent M&A (mergers and acquisitions) research team, and it is built on the Claude Managed Agents API. Every company and every financial figure in it is fictitious. The code is sample code that is not maintained and does not accept contributions.